**Worked example: one client review with Claude for Financial Advisors**

Suppose an advisor has installed the Claude for Financial Advisors plugin, Anthropic's bundle of connectors and skills, and has connected Wealthbox, Zocks and iCapital. A client review is coming up.

**Before the meeting.** The pre-meeting prep skill consolidates information from connected systems into one brief. Wealthbox, a CRM, supplies client records and meeting history. A quote about Wealthbox in Anthropic's announcement said advisors can bring the client context built there into Claude for preparing for meetings, handling follow-up and drafting communications, with everything staying connected to the CRM.

**Personal context.** Zocks, an AI meeting assistant, contributes goals, life events and commitments captured from conversations. Its CEO and Co-founder, Mark Gilbert, said the expanded collaboration with Claude unites data and personal client context once fragmented across systems, and gives enterprise firms more flexibility to build AI workflows around how their advisors actually work.

**Private holdings.** The alternative investments brief pulls the household's alternatives from iCapital. That company said advisors need easier ways to navigate complexity as private markets take a larger share of client portfolios, and that it combines a comprehensive marketplace with data and infrastructure for managing specialized investments, which can be connected through Claude.

**After the meeting.** The post-meeting notes and follow-up skill turns the transcript into a summary, a recap email and CRM tasks, which await the advisor's approval. Ritholtz described this pattern: busy work advances across existing systems, and the advisor stays in the loop on anything reaching the client. It called the math "hours, not headcount" and said, "Nobody at Ritholtz is going to be replaced by a chatbot."